Someone who wants Claude Opus 5.6 to generate output at a higher rate should look to Google Cloud, where both the Anthropic managed and the Google managed offerings of Claude Models provide it. With Claude Opus 5, the faster option exists as a research preview. For Claude Opus 5.5, Claude Mythos 5.2 and Claude Fable 5.2 it is available, with platforms listed per model. These statuses describe fast mode, the premium-priced, higher-speed option on Claude Platform.